**Q: I assumed that using our parent organization's key with an `organization_ids[]` filter would give me exactly what the child org's own key sees in the Claude Compliance API. The results differ. Why?**

The two requests are not equivalent on `GET /v1/compliance/activities`. Some activities apply to several organizations (some sign-ins, failed sign-ins and sign-outs, and some changes to the parent's security settings), and the feed stores a copy of each one per organization.

Whether you receive those copies depends on the key. A key restricted to one organization returns that organization's copies. A key for the parent organization never returns copies, and adding an `organization_ids[]` filter does not change this. If you want the copies recorded for a particular organization, call the endpoint with a key restricted to that organization.